The registry-sync agent in the Legal Builder Hub plugin, from Anthropic's `claude-for-legal` repository, runs on a schedule and watches registries for new and updated community skills. Its Slack notifications have a prerequisite: a Slack MCP server must be configured in the user's environment. If no such server is set up, the agent writes its digest to a file instead of posting to Slack.